### `organization_url_fetch_disabled` and project analytics in PHP SDK 1.17.0

`organization_url_fetch_disabled` is an API error code that the Anthropic PHP SDK (anthropic-sdk-php) added in version 1.17.0, released on 2026-12-03. That version contained one other feature, an analytics list of projects in the new projects experience. The list was added as a beta feature. These two API additions were the only features recorded for the 1.17.0 release of the PHP SDK.